When a due-diligence questionnaire asks how an investment firm governs its own use of AI, Claude follows its usual questionnaire process. If approved language exists, the answer is drafted from it with a cited source; if none exists, subject-matter experts receive the question. This handling of AI governance questions is described by Anthropic in the investor relations part of "The AI investment firm," its guide for such firms.